**Who chooses how much server data the model sees in MCP?**

Suppose a server holds a record of past trips, and only part of it matters for the current request. The AI application can pick out the relevant parts, narrow the data with a keyword or embedding search, or forward everything unprocessed to the model. That choice belongs to the application, which reads the information directly from the server. In the Model Context Protocol (MCP), data handled in this application-driven way is exposed as resources.